Loopback is the default bind of the Chat SDK × Claude Managed Agents quickstart in anthropics/claude-quickstarts because, as shipped, the app trusts whoever calls it. Two precautions follow for deployment. A real session lookup has to go in before the `HOST` variable is set, and platform-level access protection stays on for any deploy that goes out earlier than that change. The code to replace is the demo `getUser` in `src/bot.ts`.